A graduate student writing about national AI plans in Africa is looking for a statement of what one country hopes to gain from working with an AI company.

Anthropic's Claude for government page includes an unnamed testimonial about Rwanda. It says: "This partnership with Anthropic is an important milestone in Rwanda's AI journey." The speaker goes on to state a goal, which is "to continue to design and deploy AI solutions that can be applied at a national level to strengthen education, advance health outcomes, and enhance governance with an emphasis on our context."

The three areas named are education, health outcomes, and governance. The student should note that the testimonial states a goal and does not report results, and that it carries no speaker's name.